# Retry policy for IP allowlist writes

Clients that replace an organization's IP allowlist through the Claude Admin API (beta, `anthropic-beta: admin-ip-allowlist-2026-10-22`) should sort failures into four classes. The code to branch on is `error.details.error_code`. A refused request saves nothing.

**Class 1: pause, then resend.**
- 409 `ip_allowlist_busy`: some other change to the organization was under way. Pause for a few seconds.
- 429: a rate limit was exceeded. Pause for the time given in `retry-after`. The allowance is 60 writes and 300 reads per minute per organization, independent of other Admin API limits, and writes that alter nothing count toward it.

**Class 2: rebuild, then send.**
- 409 `ip_allowlist_version_mismatch`: the `ip_ranges_version` sent (the identifier returned with the list) doesn't match the stored list. Fetch the list, apply the change to it and submit the result.

**Class 3: outcome unknown, so read first.**
- A timeout, an automatic retry, or a 503 (the list couldn't be read or saved, or the save couldn't be confirmed). An earlier attempt may have been stored. Wait a few seconds and read the list before another try. Repeating a write that was saved changes nothing, provided that nothing else altered the list.

**Class 4: resending unchanged won't help.**
- 403 `sandbox_egress_restricted`: the call came from a Claude sandbox with restricted network access and has to be sent from outside it.
- 403 `ip_allowlist_changes_disabled`: Anthropic sets this organization's list. Reads work, replacement doesn't, and Anthropic support is the contact.
- 400 `organization_type_not_supported`: the endpoints don't serve this type of organization, for example one that is no longer on Claude Enterprise. Use a credential from a Claude Console or Claude Enterprise organization.
- 403 or 404 for an organization that a cloud platform manages: the endpoints aren't available there.